Giving Claude the Anthropic-defined computer or browser member tools through a single toolset entry is currently a Messages API capability on Claude Platform. An agent built with Claude Managed Agents cannot use those entries as agent tools at present, and works instead with custom tools, MCP toolsets and the built-in agent toolset of that product. The entries limited in this way are the two client toolsets, `browser_toolset_20260801` and `computer_toolset_20260801`.